A freelance developer named Priya is building an app for a small advertising studio. The studio wants clients to generate short video clips, still images and audio from inside the app, using Runway's generation services. Priya has never worked with Runway before and wants direction on how to wire these features into her code.

Runway Dev, a plugin listed in the Claude marketplace on claude.com, addresses this kind of job. According to its listing, the plugin gives guidance for integrating video, image and audio generation with the Runway API and with Runway's official SDKs. All three media types that the studio asked for fall within that scope, and the guidance covers both routes, whether Priya works with the Runway API or builds on an official SDK. She can find the plugin at https://claude.com/marketplace/plugins/runway-dev.